**Questions security reviewers ask about the published EFS CloudFormation and Terraform files**

These answers apply to a customer-held Amazon S3 bucket for Enterprise Frontier Safeguards (EFS) on Claude Platform, where a platform's customer owns the bucket.

*What are the files in Anthropic's documentation for?*
Reading. The CloudFormation template and the Terraform file shown there define seven roles, and the copies let a reviewer inspect every role's complete policy before anything is created.

*After approving a copy, can we deploy that same text?*
No. Where Anthropic's AWS organization ID belongs, the copies have the stand-in `o-xxxxxxxxxx`. A setup created from either copy fails the **Test setup** check.

*Both files open with deployment instructions. Don't those apply?*
The headers of both files do explain how to deploy, but that does not change the status of the copies. They remain review material and must not be deployed.

*May we reuse just a trust policy in our own infrastructure code?*
That is ruled out too. No trust policy should be lifted from the published copies.

*Which file is deployed, then, and by whom?*
The customer runs the file, and it runs only the one supplied by the **Connect storage** dialog box in its Create in AWS step.

*Does the customer have to look up identifiers for those commands?*
Not the platform's organization ID or the customer's own user profile ID. The commands in the Create in AWS step come with both values already filled in.